Marguerite, a technical writer using a trackpad, finds it awkward to drag across long passages of Claude's replies when she wants to reuse them in release notes.

Claude Code's fullscreen rendering (a research preview) offers several ways to select text in the conversation. Click and drag works anywhere. A double-click selects a word, file path, or URL, and a triple-click selects the line. To avoid dragging entirely, she can click where the passage starts, then hold `Shift` and click where it ends.

Some terminals don't select text on a `Shift`-click. If hers is one of them, she can double-click a word, extend the selection by holding `Shift` and pressing the arrow keys, and then press `Ctrl+C` to copy it.